A procurement lead asks the legal team to forward its review of a vendor contract so he can pass it to the vendor's account manager. The lawyer has to decide what can leave the team.

The vendor-agreement-review skill in Anthropic's claude-for-legal repository warns that the review memo and the underlying agreement may be privileged, confidential, or both, and that the memo inherits that status. It sets three handling rules. The memo is distributed only within the privilege circle, the group with whom sharing does not waive the protection; the skill places vendors and counterparties outside it. The memo is marked and stored where privileged materials live. The work-product header at the top is stripped before any external delivery, such as counterparty redlines or stakeholder summaries.

The full memo therefore stays inside the circle, and redlines sent to the vendor carry no work-product header.